**Worked example: which credential does Claude Code pick?**

Dana has a working claude.ai login in Claude Code and an Anthropic profile (a named credential configuration file) called `default`, created by `ant auth login`, so its auth mode is `user_oauth`. She sets no cloud provider, gateway, API key or token credentials, and she doesn't use bare mode.

Claude Code checks three sources in order and stops at the first that is set: the named profile, the federation variables, then the active profile.

**Case 1: no variables.** Only the active profile applies, here the one named `default`. An active `user_oauth` profile ranks below a claude.ai login that still works, so her login wins. An active `oidc_federation` profile would have ranked above it.

**Case 2: she sets only `ANTHROPIC_FEDERATION_RULE_ID`.** Nothing changes, because the federation source counts only when `ANTHROPIC_ORGANIZATION_ID` is set too.

**Case 3: she sets both.** The Workload Identity Federation (WIF) variables now outrank her claude.ai login. To exchange her identity token, Claude Code also reads other WIF variables, such as `ANTHROPIC_IDENTITY_TOKEN_FILE`.

**Case 4: she adds a named profile.**

```bash
export ANTHROPIC_PROFILE=default
```

The search ends at this first source. A named profile ranks above a claude.ai login in either auth mode, so the `user_oauth` profile that lost in case 1 now wins.

**Case 5: `/login` saved a Claude Console API key.** That key ranks above all three sources until she runs `/logout`.

To verify a result, Dana runs `/status`. When a profile or federation source was chosen, a `Profile` row naming it replaces `Login method`, and `Organization` and `Email` rows show the account of a profile in use.